Rosa maintains the build tooling for a small game studio. She wants to package her team's habits into an add-on for Claude Code, but she has never made one and needs guidance on how to lay it out, automate checks, connect outside services and publish it.

Anthropic's Plugin Development Toolkit, the plugin named plugin-dev, is made for that job. It lives in the `plugins/plugin-dev` folder of the `anthropics/claude-plugins-official` GitHub repository, where `/plugins` holds the plugins that Anthropic develops and maintains. The toolkit offers guidance for developing Claude Code plugins in four areas: hooks (event-driven automation), MCP integration (connecting Model Context Protocol servers), plugin structure, and marketplace publishing.

Rosa can draw on its seven specialized skills one topic at a time, or run the guided command `/plugin-dev:create-plugin` to go from concept to completion.